# Turning Program Statistics into Visual Reports with Claude

Many organizations report results to boards and funders as rows of numbers in a static spreadsheet. The Claude app offers another route. It pairs analysis of the patterns in a dataset with file creation tools, so a spreadsheet of program statistics can become presentation-ready charts, infographics, dashboards, trend analyses and impact visualizations. Claude Academy describes this workflow in its "Visualize program data" use case.

**The input.** Work begins with an XLSX or CSV upload that has a column for each tracked metric. The file should contain time periods (quarters, months or years), program names and the measurements that stakeholders care about. Completeness pays off: fuller data leads to richer analysis and richer visualizations.

**The data check.** Before building visuals, Claude looks for missing values, inconsistent formats and outliers (values far from the rest of the data), and it suggests fixes for what it finds.

**The output.** A single data file and a single prompt can yield an `.xlsx` dashboard, a `.pptx` presentation and a written summary of key findings. In Claude Academy's example, built for a health nonprofit, the Excel workbook holds five sheets:

- an executive dashboard with annual key metrics and top performers
- the source data, with frozen headers and filters
- a satisfaction analysis by program and quarter
- learning outcomes, with pre/post test comparisons
- a quarterly comparison with growth indicators

Working Excel dashboards depend on code execution and file creation being enabled in Claude's settings.